**Tabletop exercise: four ways an agent's access can escape**

Run these scenarios with your team before enabling workload authorization grants, the beta feature through which a self-hosted Claude Managed Agents server signs a short-lived token identifying an agent and trades it for an OAuth access token.

**Scenario 1: a colleague creates a second agent and asks for a broad scope.** By default, any caller with a role on your server can create agents and vaults, and so pick the scope. The real limit lives at the authorization server. If its rule is wider than one agent, other agents are admitted. Note too that anyone able to start or message an agent's sessions uses that agent's access.

**Scenario 2: the access token shows up in a transcript.** An MCP server can use each token it receives, pass it on, or write it into a tool result, and tool results join the session history. The defense is to list only MCP servers whose operator you trust.

**Scenario 3: the signing key leaks.** Its holder can sign as any agent. The key stays usable until every authorization server has dropped it.

**Scenario 4: an agent targets an unexpected path.** Anyone who can save an agent or start a session can have your server send MCP requests to any path on allowed hosts and ports, and the `urls` setting does not restrict those requests. Never allow a port where a service trusts requests from your network. Before you allow hosts, the owners of both the authorization server and the MCP server must confirm that no port needed for grants has such a service. If either can't confirm it, stop: the standard setup steps don't cover that case.